The reference `SessionStore`, the mock backends' carts and `ChangeLedger` in `anthropics/commerce-agents` all live in the memory of one process. For that reason the commerce-builder plugin's `/scaffold-commerce-agent` command says to run a single worker until the app's real session store, the real cart service and a change store replace them. Adding a second worker earlier silently splits sessions and carts between processes.